An AWS account has to be linked to the organization that holds your end customers' user profiles before its Claude requests carry a profile ID. That organization can be either a Claude API organization or one on Claude Platform on AWS, and the profiles are created there. Two cautions follow the setup. Not every model and endpoint takes the ID, and one that doesn't can answer with a 400. A request that succeeds, meanwhile, may still have carried an ID with no matching profile. These are the rules for end-customer attribution on Amazon Bedrock.